The main Claude call in an app recovers from declined requests by moving to a second model, yet a job run by a background worker still ends with an empty response. The same gap can appear in a retry handler, in a subagent, or in a model call that a tool makes. Each of these sends its own requests, and a safety classifier can refuse them. What is missing is refusal fallback set up separately on each request path.